**`OKTA_ISSUER` and the four `ANTHROPIC_*` variables**

`OKTA_ISSUER`, `ANTHROPIC_FEDERATION_RULE_ID`, `ANTHROPIC_ORGANIZATION_ID`, `ANTHROPIC_SERVICE_ACCOUNT_ID` and `ANTHROPIC_WORKSPACE_ID` supply the settings in the Python example of Okta Workload Identity Federation for the Claude API. The first four are read with `os.environ[...]`, and the workspace ID is read with `os.environ.get(...)`. `OKTA_ISSUER` builds the token URL as `f"{os.environ['OKTA_ISSUER']}/v1/token"`. The others become arguments of `WorkloadIdentityCredentials`:

```python
federation_rule_id=os.environ["ANTHROPIC_FEDERATION_RULE_ID"],
organization_id=os.environ["ANTHROPIC_ORGANIZATION_ID"],
service_account_id=os.environ["ANTHROPIC_SERVICE_ACCOUNT_ID"],
workspace_id=os.environ.get("ANTHROPIC_WORKSPACE_ID"),
```